# `BetaMessageThreadCreateParams` and `BetaMessageThreadSendParams`

In the Anthropic Go SDK, `anthropic.BetaMessageThreadCreateParams` configures a message thread (a beta feature that keeps the conversation on the server), and `anthropic.BetaMessageThreadSendParams` carries one turn. The example below sets `Model`, `MaxTokens` and `System` in the create params, while the `thread.Send` call passes only the new message in `Messages`.

```go
thread := client.Beta.Messages.NewThread(anthropic.BetaMessageThreadCreateParams{
	Model:     anthropic.ModelClaudeSonnet5_6,
	MaxTokens: 1024,
	System:    []anthropic.BetaTextBlockParam{{Text: "You are a concise assistant."}},
})

first, err := thread.Send(ctx, anthropic.BetaMessageThreadSendParams{
	Messages: []anthropic.BetaMessageParam{anthropic.NewBetaUserMessage(anthropic.NewBetaTextBlock("What is a goroutine?"))},
})
```